`redirect_uri`, `state` and `code_challenge` each have format rules in a Claude Platform OAuth (beta) pushed authorization request (PAR). The `redirect_uri` must be an exact match for a registered redirect URI, and `state` must be random and single-use; each can be up to 2,048 characters. The `code_challenge` is derived from a PKCE `code_verifier` of 43 to 128 characters, is sent without padding, and is paired with a fixed method:

```text
code_challenge        = BASE64URL(SHA256(code_verifier))
code_challenge_method = S256
```